**I'm new to the admin side of Claude. How do I find out how much each skill got used yesterday?**

Call Get Skill Usage, which belongs to the Claude API's organization Analytics endpoints. It returns usage for each skill on a given day, which suits a question about yesterday:

```
GET /v1/organizations/analytics/skills
```

The response uses cursor-based pagination. In practice, the results are divided into pages, and a cursor takes you from one page to the following one. Skills have this endpoint to themselves: plugin usage comes from GET `/v1/organizations/analytics/plugins`, and connector usage comes from GET `/v1/organizations/analytics/connectors`.